# Worked example: pricing one workload across Claude Fable and Opus versions

A team's monthly workload consumes 10 million input tokens and produces 2 million output tokens. Claude base prices are quoted per MTok (million tokens), so the cost is 10 times the input rate plus 2 times the output rate. The figures assume identical token counts on every model and no discounts.

| Model | Input / output rate | Calculation | Total |
| :-- | :-- | :-- | :-- |
| Claude Fable 5.2 | $8 / $40 | 80 + 80 | $160 |
| Claude Fable 5.1, Fable 5 | $10 / $50 | 100 + 100 | $200 |
| Claude Opus 5.6, Opus 5.5 | $4 / $20 | 40 + 40 | $80 |
| Claude Opus 5, 4.8, 4.7, 4.6, 4.5 | $5 / $25 | 50 + 50 | $100 |
| Claude Opus 4.1, Opus 4 | $15 / $75 | 150 + 150 | $300 |

Staying on Claude Fable 5.1 or Fable 5 adds $40 over Claude Fable 5.2 and buys no larger limits, since all three have a 1M-token context window and 128K max output.

Limits separate the Opus rows further. Versions from Claude Opus 4.6 through Claude Opus 5.6 provide 1M context and 128K output. Claude Opus 4.5 stops at 200K context and 64K output despite costing the same as Claude Opus 4.6. Claude Opus 4.1 and Opus 4 allow 200K context and 32K output, and both are retired: Opus 4.1 except on Claude Models on Google Cloud (Google managed) and Bedrock, Opus 4 except on Claude Models on Google Cloud (Google managed).

Claude Fable 5.2 and Claude Opus 5.6 belong to the latest lineup, alongside Claude Sonnet 5.6 and Claude Haiku 5.5, which is the default choice where possible.